After a late file turns up, an operations analyst runs the morning summary a second time and fears that the day will now be counted twice. The pulse day record contract in the claude-for-manufacturing plugin, from Anthropic's claude-plugins-official repository, says this cannot happen. Each record is stored in `pulse_days` under a `record_key` of the form `<site>_<YYYY-MM-DD>`:

```yaml
record_key: Fairview_2026-08-31
```

Because the write is a `set` by key, a re-run for the same day overwrites the earlier record, and no second record with that `record_key` is created. The contract still covers the supposedly impossible case. If a reader, such as the Operations Command Center dashboard's trend panel, ever sees two records with the same key, it reports both and uses neither.